An internal tools developer, Hana, has a settings panel that lets colleagues grant the agent an extra folder while it works. Testers report that the change seems ignored until they send another message.

This is the expected timing for `applyFlagSettings()`, the TypeScript Agent SDK's `Query` method for changing settings on a running session. These keys apply on the next turn:

- `ultracode`
- `permissions` rules
- `permissions.additionalDirectories`
- `hooks`
- `skillOverrides`
- `agent`

`fastMode` follows a slightly different rule: it applies by the next turn, and it can apply sooner when it is being turned off.

Hana's extra folder is a `permissions.additionalDirectories` change, so her panel should tell users that it takes effect on the next turn. The method is only available in streaming input mode, and the Python SDK has no equivalent.